**Adding `agent.custom_tool_use` to the confirmation check**

`agent.custom_tool_use` joins `agent.tool_use` and `agent.mcp_tool_use` in the approval branch of an event loop once the Claude Managed Agents session tool runner is in use. The runner in the Anthropic Python SDK sends no confirmations, so a custom call with `evaluated_permission == "ask"` depends on the developer's loop for an answer.

```python
needs_decision = (
    event.type in ("agent.tool_use", "agent.mcp_tool_use", "agent.custom_tool_use")
    and event.evaluated_permission == "ask"
)
```

The loop answers allow or deny and stops there; executing the tool remains the runner's job.